**Hook feedback in the Claude Code spinner**

The spinner in Claude Code began reporting running hooks in version 2.1.271, released September 14, 2026. While a SessionStart, UserPromptSubmit, PreToolUse or SessionEnd hook ran, the spinner said so and showed the elapsed time. The release also let Esc cancel a prompt that was waiting on a SessionStart hook.